The investigation-memo skill in Anthropic's `employment-legal` plugin instructs that all of its output be marked "PRIVILEGED AND CONFIDENTIAL — ATTORNEY WORK PRODUCT". Because the rule covers all output, it applies both to the first cut of the memo drafted from the investigation log and to an updated draft. The plugin's README says that privilege markers are applied conservatively "so nothing waives by accident."